The `mcp` section of the settings file is where self-hosted Claude Managed Agents keeps its allowlist of Model Context Protocol (MCP) servers. If your file has this section already, edit it and put the new exact hostname in its `allowed_hostnames` list. The shape is as follows:

```yaml
mcp:
  allowed_hostnames:
    - mcp.example.com
```

Apply the change before saving an agent that uses the newly listed host.